On a VM or bare-metal host, the Idira Secure Workload Access (SWA) Agent is reached at `unix:///run/swa-agent/api.sock`. In Kubernetes the address is `unix:///tmp/swa-agent/public/api.sock`, available after a `hostPath` volume mounts `/tmp/swa-agent/public` at that same path in the application container. A token provider, the function that gives the Anthropic SDK a JWT-SVID (identity token) for Workload Identity Federation, needs one of these addresses. Whoever can fetch that JWT-SVID can call the Claude API as the workload, so limit the processes that can reach the socket. The address goes in `SPIFFE_ENDPOINT_SOCKET`, shown here for a VM:

```bash
export SPIFFE_ENDPOINT_SOCKET="unix:///run/swa-agent/api.sock"
```